Late on a Friday, Grace, an on-call engineer, tells the nightly update job to hold one plugin at its current version. She types the name in a hurry and gets a letter wrong. How would she find out?

The job runs `bump-plugin-shas`, a GitHub Action in the anthropics/claude-plugins-community repository, and she used its `freeze-shas` input, which holds pinned plugins at their current commit SHA. When a listed name matches no pinned entry, or when the name falls outside the pattern `[a-z0-9-]{2,64}` (2 to 64 lowercase letters, digits or hyphens), the action surfaces a workflow `::warning`. In that case the pin is not protected, so the plugin she meant to hold can still be bumped. The warning exists so that a mistyped freeze can't fail silently; Grace reads it in the run and corrects the name.